**When the Claude SDK thread helper re-uploads history, is it byte-for-byte what I originally sent?**

Not quite. Whenever the helper for message threads (a beta feature) sends earlier turns a second time, for example in a replay after `thread_not_found` or on the first turn of a copy made with `thread.fork()`, it leaves out the `cache_control` breakpoints on those earlier turns. Four parts go out exactly as you supplied them: your newest messages, `system`, `tools`, and the top-level `cache_control`.

If you use async tools, the replay resends two kinds of block as you sent them: a `tool_result` block with `status: "running"`, and a later block for such a call.